**Porting a Claude Managed Agents GitHub setup from TypeScript to Python**

A team that moves this setup between SDKs keeps every field name. The syntax changes: the TypeScript calls take one object, the Python calls take keyword arguments, `true` and `false` become `True` and `False`, and `process.env.GITHUB_TOKEN` becomes `os.environ["GITHUB_TOKEN"]`.

```python
import os

agent = client.beta.agents.create(
    name="GitHub Agent",
    model="claude-opus-5-6",
    mcp_servers=[{
        "type": "url",
        "name": "github",
        "url": "https://api.githubcopilot.com/mcp/",
    }],
    tools=[
        {
            "type": "agent_toolset_20260401",
            "default_config": {"enabled": True, "permission_policy": {"type": "auto"}},
            "configs": [
                {"name": "web_fetch", "enabled": False},
                {"name": "web_search", "enabled": False},
            ],
        },
        {"type": "mcp_toolset", "mcp_server_name": "github"},
    ],
)

session = client.beta.sessions.create(
    agent=agent.id,
    environment_id=env_id,
    vault_ids=[vault_id],
    resources=[{
        "type": "github_repository",
        "url": "https://github.com/owner/repo",
        "authorization_token": os.environ["GITHUB_TOKEN"],
        "checkout": {"type": "branch", "name": "main"},
    }],
)
```

Four things should survive the port intact.

First, the string `"github"` occurs twice in the agent call. It names the GitHub MCP server in `mcp_servers`, and `mcp_server_name` in the `mcp_toolset` entry refers back to it. Both entries are needed for the agent to get the GitHub MCP tools.

Second, the built-in toolset is on by default through `default_config`, with an `auto` permission policy, while `configs` switches off `web_fetch` and `web_search` by name.

Third, the session call passes four arguments. `agent` receives the ID of the agent just created, `environment_id` names the environment (the reusable template for the container), and both `vault_ids` and `resources` are lists, even with one item each.

Fourth, the repository entry takes its token from the `GITHUB_TOKEN` environment variable and checks out the branch `main`. The `checkout` field is optional; without it the repository's default branch is used.